**Does `"end_turn"` mean a Managed Agents turn wasn't refused?**

*I ported my logic from the Messages API, where I only look at the stop reason. In Managed Agents I assume that `stop_reason.type` of `"end_turn"` means the turn finished cleanly. Is that safe?*

That assumption will let some refusals through. On the `session.status_idle` event, which marks the session going idle after a refused turn ends, `stop_reason.type` can be `"end_turn"` even though the turn was refused. A check on the stop reason alone would record such a turn as a normal completion.

Add `stop_details.type` to the check. The rule for Managed Agents is that a turn is refused when `stop_details.type` or `stop_reason.type` equals `"refusal"`. This applies on the Claude API and Claude Platform on AWS, where Managed Agents support for streaming refusals is in beta.